Counting the documents in a Claude Managed Agents (beta) memory store by counting listed items can give the wrong total. The listing mixes two types: `Memory`, an actual text document, and `MemoryPrefix`, which is not a memory document and should be left out of such a count. To narrow the listing to part of the store, the request accepts a `path_prefix` filter and a `depth` filter. The request is `GET /v1/memory_stores/{memory_store_id}/memories`, and the operation is named ListMemories.